The `tool_use` and `tool_result` pair is how a user-defined tool works on the Claude API. A user-defined tool is one that the developer describes with a name, a description and a JSON Schema. Claude's response contains a `tool_use` block holding the input, and the application must then run the tool with that input, return the output in a `tool_result` message and continue the conversation. Server-side tools, code execution among them, differ: they run on Anthropic's infrastructure, so the client has nothing to execute.